A museum's collections team wants Claude to look up artifact records on a private server. The engineer who installed the connection typed the wrong hostname, yet the installer accepted it, so she assumed the value had been verified.

It hadn't been. The setup component of an MCP tunnel in Claude Enterprise stores the tunnel domain and the tunnel ID at its first run, and it can't check the domain. A mistyped domain is saved just like a correct one.

When troubleshooting points to a wrong stored domain or ID, she follows the correction procedure in order: edit the wrong value without deploying, get credentials for the correct tunnel if they're needed, then deploy. An Owner reads the right values from the tunnel's page in claude.ai. For a research preview tunnel, the procedure applies only on release 3.0.0 or later.